A pilot project is winding down, and Nomvula no longer wants her never-ending incident feed to outlive the team. She would prefer it to lapse if nobody keeps renewing it.

In the MCP Events Extension (SEP-3415, 2026-10-05), every `events/subscribe` refresh of a webhook subscription grants the TTL (time to live) again. The refresh carries a `ttlMs` suggestion that may differ from the earlier one, and the server returns a fresh `refreshBefore` under the same rules as the initial subscribe. To convert her no-expiry subscription back to a finite one, Nomvula refreshes with the same principal, `delivery.url`, `name` and `arguments`, and suggests a finite value:

```jsonc
"ttlMs": 3600000
```

A different `ttlMs` can likewise lengthen or shorten a client's refresh cadence. She then schedules refreshes from the returned `refreshBefore`.